**To take one workspace off a telemetry destination, do I need to delete the destination and recreate it?**

No, deleting the destination would also delete its whole workspace list. The Claude API has a narrower endpoint, Remove a Telemetry Destination Workspace, which takes one workspace off a destination's workspace list:

```
DELETE /v1/organizations/telemetry_destinations/{destination_id}/workspaces/{workspace_id}
```

Put the telemetry destination's ID in `{destination_id}` and the workspace's ID in `{workspace_id}`. The request removes that single workspace from the list. Note the longer path: `DELETE /v1/organizations/telemetry_destinations/{destination_id}` without the workspace segment is the call that deletes the destination itself.